A product-description generator reuses one set of instructions across thousands of calls. A research assistant carries a large body of background text, a translator's prompt holds many sample pairs, and a travel-planning chat runs for dozens of turns. These four cases (consistent instructions, large context, many examples, long conversations) share a repeated opening that the Claude API can resume from, reducing processing time and cost. The feature that does this is prompt caching.